An engineering lead at a startup has a handful of people and an idea for a tool that turns written requests into finished design work. Before planning anything, he wants to hear how another team of modest size built something similar.

The Code with Claude session "Designing with Claude: from prompt to production" covered that subject. It dealt with how a small team built Claude Design, a design tool in which a user describes what they want in plain language. Anthropic's description of the session calls it "a design tool that ships in your brand, from prompt to production," and says that its outputs are production-quality.

The session fits his question because its topic was the building of Claude Design by a small team. To follow it, he can open the session page at https://claude.com/code-with-claude/session/ldn-designing-with-claude-from-prompt-to-production and choose "Watch recording."